**Decision guide: can your setup use Code Mode in Claude Code?**

Code Mode is an experimental Claude Code option in which Claude makes several tool calls in one step by writing JavaScript. These questions check a setup against the conditions that Anthropic's changelog gives.

**What kind of session do you run?** Code Mode works in interactive terminal sessions.

**How do you reach Claude?**
- A Claude subscription or a Claude Console account is supported.
- Cloud providers such as Amazon Bedrock, Google Cloud's Agent Platform, and Microsoft Foundry are supported too, on Claude Code version 2.1.331 or later. Anthropic added this route in a December 10 update to its November 12, 2026 entry.
- Gateways are excluded, since Code Mode isn't available through them.

**Does your organization use the HIPAA configuration or zero data retention?** If either applies, Code Mode isn't available to that organization.

**Which model do you use?** It must be Claude Opus 5.5, Claude Sonnet 5.5, Claude Haiku 5.5, or Claude Fable 5.2.

**Can you accept an experimental feature?** Code Mode stays off unless you opt in, and Anthropic says it may change or be removed in any release.

Passing these checks doesn't settle eligibility completely, because other requirements appear in the Code Mode docs.